While scripting a small dashboard around `claude agents --json`, Ruth, a platform engineer, sees a Claude Code session listed as `my-app-3f`. She plans to save that label and reopen the conversation with it later.

That won't work. `my-app-3f` is a default display name, which Claude Code gives an unnamed interactive session when it starts: the working directory's name plus a two-character suffix. It is not a resume handle. It shows up in listings of running sessions, such as `claude agents --json` output, until a name the user sets or a generated title replaces it. Before v2.1.341, it stays until the user names the session or accepts a plan.

For something she can resume with, Ruth can set a name using `claude -n <name>` or `/rename <name>`, or use the generated title, and pass it to `claude --resume`.